**Can tools be defined for Claude through AWS, Google Cloud or Microsoft?**

Yes, on all three. On AWS, the options are Claude Platform on AWS and Amazon Bedrock, including bedrock-runtime. On Google Cloud, both the Google managed and Anthropic managed forms of Claude Models qualify. Microsoft Foundry is covered too, as is Anthropic's own Claude API. On every one of these, defining tools for Claude is marked stable.